**How many cache markers are left for a new turn?**

Say a Claude API message thread (beta) was created with one breakpoint on `tools`, one on `system`, and a top-level `cache_control`. Every continue request then starts with three of its four allowed breakpoints used, even though it omits `system` and `tools`. One remains for the new message blocks. Markers on messages already stored take no slot. Adding two markers to the new messages makes five, and the API answers with a 400 error whose code is `thread_unsupported_request`.